A program manager at a construction firm has three questions from her leadership. Where would AI matter most in their line of business? How can she get other departments to back the spending? And how will staff learn to use it?

Anthropic's Enterprise AI Transformation Guide addresses all three. It walks through how to implement Anthropic's three-step approach (lay the foundation, launch a pilot, scale impact), and it says that in the process it covers how to:

- Identify high-impact use cases specific to an organization's industry
- Build effective business cases that secure cross-functional support
- Drive AI upskilling and adoption across the organization

The first item speaks to where AI would matter in her industry. The second concerns winning support from several functions. The third, upskilling, is about raising employees' AI skills and getting the tools adopted.